**Am I right that the ownership breakdown can be left out of an initiation report built on Anthropic's initiating-coverage template when the company doesn't disclose it?**

Yes. The initiating-coverage skill's report template in the anthropics/financial-services repository marks Ownership Structure "[if disclosed]." When the information is available, that part covers major shareholders and their ownership percentages, strategic investors, employee ownership and insider ownership trends.

Corporate Structure & Governance is a separate part and carries no such condition. It covers the entity type (C-Corp, PBC, etc.), board composition and special governance features. Its one optional element is a governance diagram, which is included if applicable.